**`file_upload` and the download directory**

`file_upload`, the disabled-by-default member of the Claude API's `browser_toolset_20260801` that sets files on a file-input element, should draw from a dedicated, allowlisted upload directory. The browser's download directory must not serve as that directory. If it does, every file that a page causes the browser to download becomes uploadable, even though the upload directory is supposed to hold only files meant for the task.